**`created_by` on a Plugin object**

`created_by` identifies who created a Plugin in the Plugins API, which is offered to Claude Enterprise organizations only (not Claude Console organizations or those with HIPAA readiness enabled). It has two shapes. A `user_actor` is a member of the organization and carries `user_id` plus `email_address`, which may be null, for example when the person is no longer a member. An `api_actor` is an Admin API key and carries `api_key_id`, in the same form the Compliance API activity feed uses. The field is null when no creator is recorded.

```json
"created_by": {
  "email_address": "user@example.com",
  "type": "user_actor",
  "user_id": "user_01WxYzAbCdEfGhJkMnPqRsTu"
}
```